Controlling whether a skill is visible to Claude and in the `/` menu happens in a Claude Code list where `Space` or `Enter` steps through a skill's visibility and `Esc` saves your changes and exits. The same list narrows as you type a name, description, or source, and pressing `t` orders it by token count. Open it with `/skills`. Visibility stays locked for plugin skills, for skills setting `disable-model-invocation: true` in frontmatter, and for any with a `skillOverrides` entry from managed settings or `--settings`.